**Worked Example: Coding a Two-Diagnosis Visit with the icd10-cm-skill**

Consider an outpatient note whose reason for the visit is depression, with no subtype documented. The clinician also refills medication for type 2 diabetes and links no complication to it. The icd10-cm-skill in Anthropic's anthropics/healthcare repository directs Claude to handle the note as follows.

For each diagnosis, Claude calls the ICD-10 Codes connector's `search_codes` tool with `code_type="diagnosis"`. The query uses the note's wording plus the specificity decision made earlier. The depression is undetailed, so "unspecified" goes into its search terms. This diagnosis is the skill's own example of stale recall: according to the skill, "depression, unspecified" has been F32.A since 2022, and F32.9 is not the code for it. For type 2 diabetes with no complication linked in the note, the skill gives E11.9.

Step 4 is a final pass over the draft list, and a code survives only if it passes all three tests:

1. The note shows that the condition was evaluated, managed or treated at this visit. A medication refill counts as managed, so the diabetes qualifies.
2. The specificity equals what the note documents.
3. The code is the only one listed for that diagnosis, is at full billable length and came from a lookup result.

Had the draft held two codes for the depression, one would be deleted before answering.

Assuming the connector returned and confirmed both codes with dots, the reply ends with labeled lines that identify the first-listed diagnosis:

```
First-listed: F32.A
Secondary: E11.9
```

The codes stay as the connector gave them, and any adjustment for a particular claims system is made downstream.